**What a successful create call leaves unsettled in Claude Tag**

When the Claude Tag API (beta, Claude Enterprise organizations only) returns a new Bundle credential, the fields passed validation. Four questions about real traffic remain.

**Will the credential ever apply?** Credentials have no effect on requests that domain entries don't cover, and the API takes such hosts in `allowed_hosts` anyway. In an environment that Anthropic hosts, requests to GitHub fall in this group, along with requests made by Claude's fetch tool.

**Will this credential be the one sent?** Only certain overlaps are stopped with `409`; others are stored. If several credentials match one request, Claude Tag sends whichever ranks first in the order of precedence. A tie at the same level can't be settled by the admin. A second hazard is an allow entry that matches the same request, which can strip the request of its credential in some channels. Avoid adding an allow entry for traffic that a credential already covers.

**Is the path boundary where it appears to be?** A prefix is compared as text. `/v1/data` therefore also admits `/v1/data-2`. Adding a slash, `/v1/data/`, restricts the match to paths beneath it and drops `/v1/data` itself. Neither form replaces the permissions of the service, where the secret should be limited as well.

**Does the token carry the requested access?** An `oauth2_jwt_bearer` credential exchanges a signed JWT for an access token. Its optional `subject` sets the `sub` claim, and its optional `scope` sets the `scope` claim. The JWT is the only place where Claude Tag sends `scope`. When the service doesn't read it from there, the resulting token may be broader or narrower than what was asked.